**Q: I'm brand new to Claude. Do I need to choose an effort level before I start?**

You don't have to. Claude comes set at a default effort level, which is the recommended balance for everyday work. Effort is the setting for how thoroughly Claude works on a task before replying, and the default weighs thoroughness against speed and usage. It works well for most tasks in Claude Chat and Cowork.

No single balance fits all work, though, which is why the controls exist. They let you spend more on the tasks you decide are worth it and less on the ones that aren't.